A platform engineer for a hotel-booking service is writing a small wrapper script around the command that applies the team's Claude Platform resource files. He has been guessing option names from other tools he knows, and he wants the real list so that the wrapper can reject typos.

The command is `ant apply`, part of the Anthropic CLI (`ant`), and it is the recommended way to keep agents, environments, skills, memory stores, vaults and deployments as version-controlled files. It accepts these six flags:

```
--dry-run
--yes
--force
--prune
--upgrade
--lock-file
```

A call with one of them looks like this:

```
ant apply --dry-run
```

He can use these spellings in the wrapper's list of known options. The `ant apply` page on platform.claude.com describes the exact behavior of each flag.